**Design Note: Keeping a Multi-Index RAG Retriever Open to New Search Methods**

**Context.** The hybrid search pipeline in the Claude Academy course on Claude with Google Cloud's Vertex AI, written in Python, begins with two indexes: `VectorIndex` (embeddings) and `BM25Index` (keywords). Its design allows more to be added to the retrieval-augmented generation (RAG) system later.

**The coordinator role.** The `Retriever` class leaves searching to the indexes. It sends the user's query on to each index it holds, collects their results, and produces one ranked list from them. Each index is implemented independently behind the same API.

**The contract for a new index.** A new search method needs to implement two methods, `search()` and `add_document()`, matching the existing indexes. An index specializing in named entity recognition would qualify, and so would one that handles specific document types. Once such an index is given to the `Retriever`, its results are incorporated into the final ranking automatically.

**Why the merge step scales.** Results are combined with Reciprocal Rank Fusion (RRF), which scores each document from the positions it holds in the result lists. The algorithm works however many indexes are combined, so the pipeline is not restricted to vector search plus BM25.

**What the merge does.** Inside the `Retriever`'s `search()` method, the course's notebook code proceeds in this order:
1. It records each document's rank across all the search results in `doc_ranks`.
2. It computes each document's RRF score with `calc_rrf_score`.
3. It keeps the documents whose score is above 0.
4. It returns the top-k documents, sorted by combined score.